Diego keeps a hand-written list of Claude models in his newsroom's desktop configuration and would like the app to work out the available models on its own. Reporters currently authenticate through the gcloud CLI, and he wonders whether he missed a setting.

The newsroom connects Claude Desktop on 3P, the desktop app configured for third-party inference, to Claude Models on Google Cloud (Anthropic managed), the Claude API operated by Anthropic and billed through Google Cloud. With this provider, who supplies the model list depends on the authentication method. With in-app Google sign-in, gcloud sign-in or a credentials file, the administrator lists the models. With a helper script, an executable on each device that prints a Google access token, Claude Desktop finds them.

Diego's manual list is therefore expected under gcloud sign-in. To have Claude Desktop find the models, he would move to the helper script method.